A consulting firm's onboarding bot adds Claude to a Slack channel for each new client project and chooses when Claude should reply. Its error handler branches on a code in the response, and it crashes on some `400` responses because the code is missing.

The Claude Tag API (beta, Claude Enterprise organizations only) reports a refused `reply_mode`, the setting for how Claude takes part in a channel, in two ways. If the refused request also set the channel up, the response has the `error_code` `slack_channel_set_up_settings_refused`. In every other case, the `400` for a refused reply mode carries no `error_code` at all.

The handler therefore has to treat the field as optional. A request that sets up a channel where Claude hasn't been used and asks for `{"type": "thread"}` gets the named code. An update that sends `null` to a channel already storing a mode gets a `400` without one.